The help desk at an advertising agency wants blocked employees to learn why their Claude request was stopped and where to ask for an exception. The developer was about to paste the contact details into every rejection.

Inference hooks, for Claude Enterprise organizations, already split the blocked-by-policy message in two. First comes the per-request reason, which the AI security server (the organization's HTTPS verdict service) supplies in the verdict's `deny_reason` field. After it comes a standing message that administrators configure, such as who to contact or where to request an exception. If they haven't configured one, a built-in default directs the user to contact the administrators.

So the developer keeps `deny_reason` specific to the request, and administrators put the help desk details in the standing message. For follow-up, each denial is also recorded in the organization's Activity Feed.